Which credential should a short-lived container carry? The author of a genealogy research helper, whose agent gets a fresh container per family-tree request, has been copying the orchestrator's whole environment into each one.

With Claude Managed Agents (beta) on a self-hosted environment, that copy includes `ANTHROPIC_ENVIRONMENT_KEY`, which gives access to every session in the environment and must stay out of the container. The worker inside needs `ANTHROPIC_WORK_SECRET` instead, set from `work.secret` on the claimed work item. This per-session credential also covers memory stores, the persistent files a session can attach.

Two rules apply to the secret: it goes only into the sandbox serving that session, and it is never logged. Running on the secret alone requires `ant` CLI 1.32.0, Python SDK 1.5.0, TypeScript SDK 0.125.0 or Go SDK 1.72.0, or later.